**Troubleshooting: prompt cache misses on the Claude API**

*Symptom:* Requests that include `cache_control` keep writing new cache entries, and `cache_read_input_tokens` in `usage` shows no tokens retrieved from the cache.

*Fastest first step:* Cache diagnostics makes the API compare one request with the next and name the part of the prompt that diverged. It takes care of many of the manual checks below.

1. **Timing.** A cache entry lasts 5 minutes by default. Confirm that the follow-up call arrives within the lifetime.
2. **Size.** Each model and platform has a minimum number of tokens for caching. Confirm that the content being cached reaches the minimum for the combination in use.
3. **Request settings.** Four things should remain consistent between calls: `tool_choice`, image usage, the thinking configuration and `output_config.effort`. A new `tool_choice` value invalidates the cache. So does a change in whether images are present, wherever in the prompt it happens. In both cases a fresh entry has to be created.
4. **Serialization.** Inspect the keys inside `tool_use` content blocks. Swift and Go are examples of languages that randomize key order when converting to JSON, and that reordering breaks caches. The order must be stable from call to call.
5. **Workspace.** On the Claude API, Claude Platform on AWS and Microsoft Foundry, every workspace has its own cache, so two calls from different workspaces do not reuse each other's entries. Amazon Bedrock and Claude Models on Google Cloud (Google managed) isolate caches by organization only, so this check does not apply there.